**Constituent search in the Blackbaud connector**

Constituent search is the Blackbaud connector capability that lets Claude look for donors by full or partial name across a Raiser's Edge NXT database. An example request is "Find all constituents named Williams in our database." It helps with locating donors when only part of a name is known and with finding family members. For accurate constituent lookups, use the donor's full name.